Reading a Bundle's plugins, changing them, and finding plugin IDs each depend on a different permission in the Claude Tag workflow for Slack: `read:claude_tag`, `write:claude_tag`, and `read:plugins`, in that order. All three scopes go on one Enterprise Admin API key, which you place in `ANTHROPIC_API_KEY`. Beyond the key, have the Bundle's `capp_` ID ready and satisfy the prerequisites of the Claude Tag API, a beta restricted to Claude Enterprise organizations. The Bundle is what loads plugins into Claude's sessions.